Suppose a Messages API request allows three advisor consultations per turn and the executor model attempts a fourth. The Claude API's beta advisor tool gives no advice for that call, or for any later one in the same turn.

```json
{
  "type": "advisor_20260301",
  "name": "advisor",
  "model": "claude-opus-5-6",
  "max_uses": 3
}
```

The request keeps going, and each refused call comes back as an `advisor_tool_result_error` with `error_code` set to `max_uses_exceeded`. The count normally covers the whole turn, though a turn resumed with a resumption token (Resumable Messages, beta) is counted one request at a time.